**Q: 403 from the ZDR eligibility list download. Outage? Do I just retry?**

Retrying isn't the fix for a 403. On both beta Claude API requests for Anthropic's zero data retention (ZDR) eligibility list, the one that finds the newest version and the one that downloads its CSV file, a 403 error means that your credential lacks the role these requests need. That role is developer or higher, so check the role behind the credential you're sending. In the Python SDK, the two calls are `client.beta.user_profiles.eligibility_lists.list` and `client.beta.user_profiles.eligibility_lists.download`. The error that does call for another attempt is a 503: after one, try the request again.